Suppose you want a separate Claude Platform workspace called "Production" and prefer to set it up from Python code. The Anthropic Python SDK client picks up your Admin API key from `ANTHROPIC_API_KEY`, so export it there first. A single call then makes the workspace and hands back an object from which you read `workspace.id` and `workspace.name`. That call is the `create` method on `client.organization.workspaces`:

```python
client = anthropic.Anthropic()
workspace = client.organization.workspaces.create(name="Production")
print(workspace.id, workspace.name)
```